**The `ignorePatterns` migration in Claude Code**

`ignorePatterns` was part of Claude Code's project config until version 2.0.35, released on November 6, 2025. That release migrated it to deny permissions in the localSettings. The migration therefore changed two things at once: the location moved from project config to localSettings, and the form changed from ignore patterns to deny permissions.